**Q: One of our admins says failed OneLogin logins show "Account creation is blocked." A friend at another company says their people just ended up in free Claude accounts. Same bug?**

Both can come from one cause: the person passes single sign-on, but Claude finds no provisioned account with a matching email. What follows depends on whether organization creation is restricted. With the restriction on, which is the recommended setting, the person gets "Account creation is blocked" and can go no further. With it off, the person skips past the organization and creates, or lands on, a free personal account in place of the provisioned seat. This applies to Enterprise plans and Console organizations that use SCIM provisioning.